**Q: I'm scripting our Anthropic organization setup in Go. Where do federation rules live in the SDK, and how do I create one?**

In the Anthropic Go SDK (anthropic-sdk-go), an organization's federation rules are managed through `client.Organization.Federation.Rules`. That service has five methods: `New`, `Get`, `Update`, `List` and `Archive`.

To create a rule, call `New` with a `context.Context` and an `anthropic.OrganizationFederationRuleNewParams` value. The SDK sends POST /v1/organizations/federation_rules and gives back a `*anthropic.FederationRule` plus an `error`.

```go
// client is your SDK client; ctx is a context.Context.
var body anthropic.OrganizationFederationRuleNewParams // fill in before calling
rule, err := client.Organization.Federation.Rules.New(ctx, body)
if err != nil {
	return err
}
_ = rule // *anthropic.FederationRule
```

No ID is passed to `New`; its only arguments are the context and the params body.